**Values parsed from my plugin's frontmatter sometimes come back wrapped in quotes. Fix?**

Strip the surrounding quotes while parsing. YAML allows both `field: value` and `field: "value"`, so a bash script that reads the frontmatter of a Claude Code plugin's `.claude/plugin-name.local.md` file can meet either form. The plugin-dev toolkit's plugin-settings reference gives this command for removing the quotes:

```bash
sed 's/^"\(.*\)"$/\1/'
```

It goes at the end of the extraction pipeline. The multi-agent-swarm plugin's hook reads its agent name like this, with `$FRONTMATTER` holding the frontmatter lines:

```bash
AGENT_NAME=$(echo "$FRONTMATTER" | grep '^agent_name:' | sed 's/agent_name: *//' | sed 's/^"\(.*\)"$/\1/')
```